**Most reliable signal that a Claude thread just compacted**

*Python SDK, message thread, threshold compaction beta. Which response field do I branch on?*

Branch on the content blocks. A thread that reaches the trigger of the `compact_20260112` edit returns a `compaction` block, and `stop_reason` is normally `"compaction"`. If safeguards blocked the summary, though, `stop_reason` is `"refusal"`, and a test on that field alone misses the event.

```python
compaction = next(
    (block for block in response.content if block.type == "compaction"), None
)
```

Once you have the block, check whether its `content` is `null`, which means no summary was written. The same advice covers code that trims history down to the block plus the last three messages: locate the block itself instead of trusting `stop_reason`.